Keeping an agent away from certain websites takes a deliberate setting when its Claude Managed Agents (beta) environment is self-hosted or has `unrestricted` networking, since neither one limits `web_search` or `web_fetch`. The control lives with the agent, and it is available whether or not the environment is self-hosted. In the agent toolset, each web tool can be disabled through `enabled: false`, confined to chosen domains through `allowed_domains`, or barred from particular domains through `blocked_domains`.